**Turning off prompt-free sessions for an organization in Claude Desktop**

An administrator who doesn't want Code tab sessions in Claude Desktop to run without routine permission prompts can remove that option centrally. The managed settings key for this is `disableAutoMode`, which turns off the Auto permission mode. Unless an administrator does so, the mode is open to all users on the Anthropic API, with one model requirement: the selected model must be Haiku 5.5, a Fable model, Claude Sonnet 4.6 or a later Sonnet, or Claude Opus 4.6 or a later Opus.